**Troubleshooting: earlier Cowork tasks after a move to Chat and Cowork unified**

These entries apply to Claude Enterprise organizations that have turned on Chat and Cowork unified, the setting for the new unified Claude experience. Turning it on leaves scheduled tasks and session history working, with nothing to update or recreate. Turning off Cowork is a separate change.

**An earlier task that ran on a member's computer opens read-only.**
This happens when Cowork is off for the member's role or for the organization. Such tasks need Cowork on at both levels for as long as members rely on them. They don't need Cowork in the cloud.

**Scheduled tasks on a member's computer have stopped.**
The cause is the same: with Cowork off for the role or the organization, scheduled tasks on that computer stop.

**An exported task won't reopen.**
That is expected. Typing `/export` in a task saves its transcript as a zip file for reference only, and the file can't be reopened as a task. Members should run it in every local task they want to keep before an admin turns Cowork off.

**An earlier cloud task isn't working.**
Check the member's role. Earlier cloud tasks need neither Cowork nor Cowork in the cloud. They keep working with Chat and Cowork unified while the role has Chat and Code execution and file creation, and a scheduled one also needs Scheduled tasks.

**A scheduled cloud task is waiting, or finished without using a tool.**
See whether the tool is set to Needs approval. Scheduled tasks in the cloud may wait for approval or finish without such tools.